**Error: "on-demand throughput isn't supported"**

"on-demand throughput isn't supported" is an error you can receive when using Claude Code through Amazon Bedrock. The fix concerns how the model is named: specify it as an inference profile ID. An example of that form is `us.anthropic.claude-sonnet-4-6`, though availability depends on your region. Run `aws bedrock list-inference-profiles --region your-region` to list the IDs that your region offers.